A developer at an event catering company has access and refresh tokens for the team's project-planning service, obtained through an OAuth sign-in, and keeps them in a scratch file while deciding how to hand them to an agent.

The planning service is reached through a Model Context Protocol (MCP) server, which gives agents tools. When an MCP server uses OAuth, self-hosted Claude Managed Agents stores its tokens in an `mcp_oauth` vault credential, and that is where these tokens belong.

Encrypted storage is required. The server refuses the credential unless it has an encryption key or a secret manager. The Kubernetes and Docker Compose installs set the encryption key, so a server installed either way meets the requirement. For refreshing to work, the developer also adds the token endpoint's exact hostname to `mcp.allowed_hostnames`.